Trust has to come before attorneys can rely on a system, according to Anthropic's case study on Steno, which adds that the legal world has been rightfully skeptical of many players in generative AI. Steno CTO Dan Anderson said his company had heard horror stories of other models citing cases that don't actually exist. In his view, working with "a high-integrity model like Claude" helps preserve customers' trust. The model Steno chose for its transcript analysis platform, Transcript Genius, is Claude 3 Opus.